A report built from the Claude Compliance API Activity Feed cannot take the name of an uploaded file, or the title of a project document or artifact, from the activity itself. Querying older periods does not help, because records created before September 24, 2026 are affected along with newer ones. As of that date, the feed always omits, nulls or sets to an empty string the two fields involved, `filename` and `title`.